**Q: Our IT team wants to roll out Claude Code policy to every developer machine ourselves. I figured we just drop a file on each one and we're done?**

One more step is needed: protect the file with OS-level permissions so end users cannot modify it. This approach is called endpoint-managed settings. Use an MDM or configuration tool such as Intune, Jamf, SCCM or Puppet to push `managed-settings.json` to all developer machines at these paths:

- macOS: `/Library/Application Support/ClaudeCode/managed-settings.json`
- Linux: `/etc/claude-code/managed-settings.json`
- Windows: `C:\Program Files\ClaudeCode\managed-settings.json`

Check for a conflict as well. If your Claude Enterprise organization also delivers server-managed settings from the admin console, those are checked first, and any keys there cause your file to be ignored entirely. Running `/status` in Claude Code shows which managed source is active.